Getting enforcement back after Inference hooks stop contacting your AI security server may take no action beyond repairing the server. In a Claude Enterprise organization whose Inference hooks settings are unchanged since the trip, a valid allow or deny answer to Anthropic's background test request resets the tripped circuit breaker. Edit any of those settings, or rotate the signing secret, and that self-reset no longer occurs. You then fix the server and reset the breaker yourself by turning on **Enforce verdicts** again.